The Compliance API Activity Feed records each case in which Anthropic preserves records outside a customer-managed encryption key (CMEK), meaning under Anthropic-managed encryption. Every instance of preservation generates a corresponding event in the feed. That event includes a reason code, which conveys the purpose of the preservation.